**Finding groups that have no custom roles**

*Writing a tidy-up report of Claude Enterprise groups with nothing attached. What exactly do I test in the Admin API response?*

Test for `role_ids` equal to `[]`. That field lists the IDs of the custom roles attached to a group, and an empty array means the group has none.

A `null` value says something different: role data was temporarily unavailable for that read. Leave such a group out of the report and retry the request, or a degraded read will be flagged as a group without roles.

When the list contains IDs, resolve them with the custom role endpoints. `GET /v1/organizations/rbac_roles/{rbac_role_id}` returns the role, and `GET /v1/organizations/rbac_roles/{rbac_role_id}/permissions` returns what it grants. A role from a different organization under your parent returns 404.